`gcloud auth application-default print-access-token` supplies the bearer token in the Google Cloud (Anthropic managed) example for Archive a Credential, the beta Claude API endpoint that archives a vault credential. Its output is substituted into the `Authorization` header. The request also sends `Content-Length`, `anthropic-version` and `anthropic-beta` headers.

```bash
curl https://claude.googleapis.com/v1/projects/$ANTHROPIC_GOOGLE_CLOUD_PROJECT/locations/global/workspaces/$ANTHROPIC_GOOGLE_CLOUD_WORKSPACE_ID/invoke/v1/vaults/$VAULT_ID/credentials/$CREDENTIAL_ID/archive \
    -X POST \
    -H 'Content-Length: 0' \
    -H 'anthropic-version: 2026-10-21' \
    -H 'anthropic-beta: managed-agents-2026-04-01' \
    -H "Authorization: Bearer $(gcloud auth application-default print-access-token)"
```